**Our staff are already signed in to Windows with their work accounts. Can Claude Desktop's Microsoft 365 connector skip the account picker?**

Yes, in third-party deployments on Windows. Claude Desktop v2.26454.0 (2026-10-06) added `microsoftAuthDefaultAccount`. When it was set to `enabled`, Connect on the Microsoft 365 connector signed in with the work account already signed in to Windows, with no account picker. The key defaulted to `disabled`, so an administrator had to set it to get this behavior.

The same release gave the Microsoft 365 connector a line showing the signed-in account and a "Use a different account" button, for people who need another account.